Before a Model Context Protocol (MCP) host, the LLM application that starts connections, lets a server see user data, it must have the user's explicit consent. Sending resource data anywhere else is likewise forbidden to the host unless the user consents, and appropriate access controls should protect user data. These rules together make up the MCP security principle called Data Privacy.